Priya runs IT for a logistics company on Claude Enterprise. Her finance director wants to know three things: what teams are doing with Claude, what people think of it, and whether a whole department can share one spending amount. She needs to find out whether tools for these questions are available to her yet.

They are. In an article dated October 28, 2026, Anthropic announced that smart reports, in-app surveys, and pooled group budgets were generally available for Claude Enterprise. Smart reports show a team's work and its cost, in-app surveys gather members' feedback, and pooled group budgets give a group one shared monthly budget. Availability varies by configuration, including for organizations with a HIPAA configuration or customer-managed encryption keys, so Priya should check the Help Center for eligibility and detailed setup steps before promising anything.